**`pluginTrustMessage` and the plugin trust warning**

`pluginTrustMessage` is a key an organization can set in Claude Code's managed settings, and Claude Code appends its text to the plugin trust warning. That warning appears in the details pane opened from the **Discover** or **Marketplaces** tab in `/plugin`, and it is identical for every plugin, whatever its marketplace. It says that plugins can run code on your computer with access to your files and shell, and that Anthropic does not control the MCP servers, files, or other software in plugins and cannot verify that they will work as intended or won't change.